# A finance lead and an engineer discuss subsidiary spend on Claude

**Finance lead:** Can one query show what each subsidiary spent in October?

**Engineer:** Yes, since each one is a child organization, meaning an organization linked under our parent. The Usage and Cost Analytics API, which is in beta, reports across children on both its usage and cost endpoints. It takes a `read:analytics` key created at the parent level. Rows add the children together unless I split them, as this Python SDK call does when authenticated with that key:

```python
client = anthropic.Anthropic()

rows = client.beta.organization.analytics.cost.list(
    starting_at="2026-10-01T00:00:00Z",
    ending_at="2026-11-01T00:00:00Z",
    group_by=["organization_id"],
    limit=100,
)

for row in rows:
    print(f"{row.group.organization_id}: {row.cost.amount} cents")
```

**Finance lead:** What if I want just two of them?

**Engineer:** `organization_ids[]` restricts the report to the IDs we list, and an ID that isn't one of our children matches nothing. That filter and the `organization_id` grouping work only with a parent's key.

**Finance lead:** One subsidiary was unlinked mid-month and another joined.

**Engineer:** Membership is judged when the request runs. The one that left disappears entirely, and the newcomer brings along its usage from before it joined. Any child with HIPAA readiness enabled is omitted too, and the response gives no sign of it.

**Finance lead:** Is October complete on November 1?

**Engineer:** I'd look at `data_refreshed_at`, which every response includes. Anything after that time is missing or partial, and earlier usage might be as well. A `null` there, with empty `data`, means nothing is available yet for any part of the range.